Every session of Ravi's support agent must begin by asking the customer, in wording his product manager approved, which plan they are on. He went looking for a place to register that question with the tool that shows Claude's multiple-choice prompts.

In the Claude Agent SDK, that tool is `AskUserQuestion`, and Claude generates both its questions and its options. The application receives them through the `canUseTool` callback, displays them, and returns the user's answers. The developer is not the author of what gets asked.

To ask users something himself, Ravi asks from his application logic. His own code shows the plan question with the exact wording and choices he wants. `AskUserQuestion` stays in use for the moments when Claude decides on its own that it needs clarification during the task.